A scheduled task in Claude Cowork is created by asking Claude to set one up or by opening Scheduled in the sidebar. This request reruns a custom audit skill weekly:

```
Set up a scheduled task for Mondays at 10am: check Competitive/Teardown-Q2 for new screenshots and re-run /heuristic-audit, updating the scorecard and flagging any heuristic where a competitor overtook us.
```

For the task to use a folder on the user's computer, that computer must stay on and awake with the Claude desktop app open.